**Which endings save a self-hosted agent's last memory changes**

Two of the three ways a self-hosted Claude Managed Agents worker can stop still get changed memory files to Anthropic. A session that finishes normally receives one last sync and a window of up to 30 s for pending uploads. Cancellation in the middle of a session drops that last sync, but changed files are uploaded anyway. Both cases end with the store directories under `/mnt/memory/` deleted. A kill is the exception, because nothing is uploaded or removed afterward. These steps form the teardown of the SDK's `EnvironmentWorker`.